An analyst who wants to see how the volatility implied by option prices compares with the volatility an asset has actually realized needs a vol surface, priced options and price history together. LSEG tools for volatility surfaces, option pricing and historical data supply those pieces, and one workflow combines them, including full Greeks for the priced options. That workflow is the `/analyze-option-vol` command of the LSEG Financial Analytics Plugin, which sits among the partner-built plugins in the GitHub repository `anthropics/financial-services`.